**Worked Example: An Evening of Multi-Room Audio with the Sonos Plugin for Claude**

This example follows a person who has added the Sonos plugin from the Claude marketplace and has speakers in a kitchen, a dining room and a living room. Each request is paired with the tools, or named operations, from the plugin's listing whose names fit the job.

*"What's on right now?"* The Sonos listing says the plugin can show what's playing anywhere in the home. The fitting tool is `get_now_playing`, and `get_households_and_groups_and_players` is the one named for the households, groups and players in the system.

*"Play this in the dining room too."* Rooms can be grouped for synchronized multi-room listening, which corresponds to `add_players_to_group`.

*"The whole thing is too loud."* Volume and mute can be set on a single speaker or on a group. Because the kitchen and dining room now form a group, the group-level pair fits: `get_group_volume` and `adjust_group_volume`.

*"Turn down only the kitchen."* For one speaker, the plugin lists the player-level pair, `get_player_volume` and `adjust_player_volume`.

*"Take the kitchen out."* Ungrouping a room matches `remove_players_from_group`.

*"Send the music to the living room."* The listing also describes moving music from one room to another, and the tool named for that is `move_audio_to_players`.